**Two failed jobs, two different reason codes in the Claude Console's authentication history: one about a subject prefix, one about a workspace. Same root cause?**

No, they are separate problems in Workload Identity Federation. The reason `match_subject_prefix` says that the JWT's `sub` claim failed the federation rule's `subject_prefix` matcher, so compare the two strings, remembering that the comparison is case-sensitive. The reason `workspace_id_required` says that the rule spans multiple workspaces and the exchange request named none, so that job needs a `wrkspc_...` ID, for instance through `ANTHROPIC_WORKSPACE_ID`. Both jobs received the same `401` `authentication_error` with the message `Authentication failed`. Only the history entries tell the two causes apart.